**Prompt caching and token trimming apply to every workload**

Prompt caching bills repeated context at a cache-read rate instead of the input price, and it works as a starting step for any workload on any Claude model. Trimming unneeded tokens is the other universal step, and both are free, with no loss of quality. Turn caching on before touching another lever. Anthropic's internal, directional measurements usually found it the largest lever. Multimodel designs, meaning an advisor or an orchestrator that brings in a second model, are narrower.